`showNotificationPreviews` is a Boolean global config key in Claude Code v2.1.348 or later that determines whether desktop notifications from your terminal preview the conversation. With the default of `true`, a notification can include the session's name and the opening of Claude's reply or question. With `false`, it carries a generic message, such as `Claude is waiting for your input`. Previews are rolling out gradually.